A reporting analyst built a table of who approved each flagged plugin, and the approver column is blank for every approval row. It fills in only on rows where the approval was later withdrawn.

She is reading the wrong field for approvals. In the Claude Compliance API activity `claude_plugin_security_scan_override_updated`, returned by `GET /v1/compliance/activities`, `allowed_by_user_id` names the administrator who had recorded the allowance only on a revocation. On an allow it is null, because the event's `actor` is the administrator who allowed the plugin version despite its security scan's verdict. Her rule becomes: when `action` is `allowed`, take the approver from `actor`; when it is `revoked`, take it from `allowed_by_user_id`. The optional date-time `allowed_at` works across both cases. It is when the allowance was recorded, and on a revocation it is when the revoked allowance had been recorded.